Claude for Microsoft 365 extends Claude Cowork to Office documents. There is a Claude add-in for each of four apps: Word, Excel, PowerPoint, and Outlook. These add-ins let a person work with Claude inside the app. Cowork, the product being extended, is Claude working directly with files, folders, and apps to produce real outputs.